**I just added Anthropic's repository, ran `sudo apt install claude-desktop`, and got `E: Unable to locate package claude-desktop`. Shouldn't apt see the repo as soon as I add it?**

It doesn't. `apt install` on its own can't see a repository that was added after the last time you ran `apt update`. The error `E: Unable to locate package claude-desktop` means apt didn't find the repository you added for the Claude desktop app on Linux (beta). Refresh the package lists after adding the repository, then try the install again:

```bash
sudo apt update
sudo apt install claude-desktop
```

Should the error persist, check that the repository entry was written, that your architecture is `amd64` or `arm64`, and that `apt update` reports no errors for `downloads.claude.ai`.